Sam, an account manager at a printing company, has a Slack group chat with a coworker and a client's marketing lead. He mentions Claude for help with a delivery schedule, and Claude replies, "Group DMs aren't supported yet. Try a channel or a 1:1 DM instead."

Claude Tag, the Claude agent in Slack, sends this reply when it can't answer in that particular group direct message (DM). There are two usual causes:

- The group DM includes someone from another company, through Slack Connect.
- The company uses Slack Enterprise Grid, and the people in the group DM share no workspace.

The client's marketing lead joined through Slack Connect, so Sam's chat matches the first cause. He asks Claude about the schedule in a channel or in a one-to-one DM instead.